**Who can accept the BAA in a Claude Enterprise organization**

Holding an Owner or Admin role in a Claude Enterprise organization isn't enough to turn on HIPAA. Accepting the Business Associate Agreement (BAA) and finishing the enablement flow are reserved for a single role, and other Owners or Admins can't stand in for it. Their part is to ask the right person to sign in to Claude and finish the process. That person is the organization's Primary Owner.